Smart Apps, at DXC Technology, are purpose-built agents that each handle a single insurance job. One example is first notice of loss, the step that takes place when an accident is reported. Anthropic's DXC customer story lists smart apps as one of the layers of Assure, DXC's orchestration platform, which has Claude running inside every layer. Reserving, meaning setting money aside for a claim, is another job the story gives as an example.